For a stand-up comedy writing partner coded in Python, the goal is simple: one chat per comedian that survives months of rewrites. The author wants the smallest loop step that lets Claude summarize old material on its own.

Threshold compaction does it. This beta Messages API feature summarizes older context once input tokens reach a threshold, 150,000 by default, and returns the summary in a `compaction` block.

```python
client = anthropic.Anthropic()

messages = [{"role": "user", "content": "Help me tighten my opening bit"}]

response = client.beta.messages.create(
    betas=["compact-2026-01-12"],
    model="claude-opus-5-6",
    max_tokens=16000,
    messages=messages,
    context_management={"edits": [{"type": "compact_20260112"}]},
)

messages.append({"role": "assistant", "content": response.content})
```

The last line keeps any `compaction` block in the history. The limit of 16,000 is the recommended minimum for Claude Opus 5.6, which writes long summaries, because `max_tokens` also caps the summary.